Overlapping text and entry areas too small for their font are the two faults that Anthropic's pdf skill, in the anthropics/skills repository, screens for before a non-fillable form is filled. Overlap would come from bounding boxes that intersect. The size problem arises when an entry box cannot accommodate the font size specified for it, as in an entry like `"entry_text": {"text": "Smith", "font_size": 10}`. Both checks are made on fields.json by the skill's script `check_bounding_boxes.py`, invoked with `python scripts/check_bounding_boxes.py fields.json`.